**How to archive a vault of agent credentials in the Claude API**

A developer who wants to archive a vault, the Claude API's store of credentials that agents use in sessions, sends a POST request to that vault's path with `/archive` appended. For a vault whose ID is `vlt_011CZkZDLs7fYzm1hXNPeRjv`, the request line reads:

```
POST /v1/vaults/vlt_011CZkZDLs7fYzm1hXNPeRjv/archive
```

The general form of the path is `/v1/vaults/{vault_id}/archive`. This operation is in beta and is called Archive a Vault.